Building a browser or desktop agent with Anthropic's Python or TypeScript SDK splits the work in two. Running the agentic loop can be left to the SDK, through its tool runner. Providing the browser or desktop falls to the developer, and so does providing the piece that operates it. In the beta browser and computer toolsets, that piece is called the driver.